**The `reloaded` line for Claude Code mods**

A `reloaded` line is Claude Code's confirmation that a change to a mod loaded. It is the line to look for after a `reload failed` message, which comes either as `reload failed: <reason>` or as `reload failed, the previous version stays loaded: <reason>`. In both cases, correct whatever the reason names and save the change, then check that `reloaded` appears.